Following a sample for serving in-house functions to an agent, an engineer at a vending machine operator gets stuck on the line that reads `ANTHROPIC_ENVIRONMENT_KEY`. His company uses Claude Models on Google Cloud (Anthropic managed), and he wants the agent to query restocking levels.

The sample's approach does not carry over to that platform. There, a Managed Agents self-hosted sandbox is served by a worker that you write yourself, and it uses Google Cloud credentials instead of the environment key.

The restocking query is a custom tool, one that the company's code executes. The agent emits an `agent.custom_tool_use` event and waits, so his worker has to send each result back as a `user.custom_tool_result` event. A worker you write yourself should also act on each call's permission outcome. Custom tools in self-hosted sandboxes are a beta feature.